The `sub` claim, which names one agent in one organization, is the claim every kind of verifier can use to authorize a Claude Tag identity token. Beyond it, the options vary by destination. A gateway or authorization server reads every claim and may rely on `tenant` and `agent_id`, which repeat the subject's two parts. An AWS trust policy matches only on `sub` and `aud`. A Google Cloud attribute condition can read either `sub` or `tenant`.